**Q: If almost nothing happened on a shift, I'd guess the On-Call Kit handoff stays short. Is that so, and how does it treat the same avoidable failure happening twice?**

Your guess is right. The `handoff` skill in Anthropic's On-Call Kit tells Claude that if the week was quiet, it should say so in two lines and stop. The skill's reason is that padding a quiet week erodes trust in loud ones.

On avoidable failures that recur, which the skill calls preventable repeats, Claude is told never to soften them and to write them plainly. The skill's own example wording is "2 auto-reverts, both preventable."